**Q: What goes where in a Claude Code plugin directory?**

The plugin-structure skill in Anthropic's anthropics/claude-plugins-official repository gives this standard layout, with every path relative to the plugin's root folder:

- `.claude-plugin/plugin.json` is the plugin manifest, and it is required.
- `commands/` holds slash commands as .md files.
- `agents/` holds subagent definitions as .md files.
- `skills/` holds one subdirectory per skill, and each skill requires a `SKILL.md` file.
- `hooks/hooks.json` contains the event handler configuration.
- `.mcp.json` contains the MCP server definitions.
- `scripts/` holds helper scripts and utilities.

A skill's file therefore has a path of the form `skills/skill-name/SKILL.md`.